**How to Cache a Long User Message for Claude on Amazon Bedrock (Python)**

These steps set up prompt caching, which lets Claude reuse the processing of a long prompt in follow-up requests.

**1. Check the length.** According to the Claude with Amazon Bedrock course from Claude Academy, content needs at least 1024 tokens to be cached. The count is the sum of all messages and parts that come before the cache point, the marker that ends the cached content. A lone "Hi there!" is far too short, while the same greeting repeated about 500 times passes the threshold.

**2. Add the cache point yourself.** Nothing is cached by default. You control caching by inserting a part with the shape `{"cachePoint": {"type": "default"}}`.

**3. Put it after the text part.** In a user message, the `cachePoint` part goes in the `content` list, directly behind the text you want cached:

```python
user_message = {
  "role": "user",
  "content": [
    {"text": "..."},
    {"cachePoint": {"type": "default"}}
  ]
}
```

Replace `"..."` with the long prompt.

**4. Decide what falls on each side.** The position of the marker draws the boundary. Claude caches its work on everything in front of the cache point. Whatever comes behind it is left out of the cache and is processed normally on every request. If the prompt has a long fixed portion such as "Summarize this long text" with the text itself, and a short instruction beginning "Focus on" that varies, place the fixed portion first, then the cache point, then the instruction as another text part.